**How Claude edits a saved note**

To change a note kept from an earlier conversation, Claude does not have to delete it and start again. It can swap text with `str_replace`, add text with `insert`, or give the file a new name with `rename`. The remaining commands are `view` for looking, `create` for new files and `delete` for removal. These files sit in a `/memories` directory, and the six commands together make up the interface of the Claude API's client-side memory tool.